**A `404` caused by a missing header when listing project tag keys**

When a hand-written HTTP call to `GET /v1/organizations/apps/project_tag_keys` in the Claude Admin API comes back with `404`, one possible cause is a missing beta header. Calls made through the SDKs or the `ant` CLI get that header added automatically, while direct requests must supply it themselves. The header that List Project Tag Keys requires is `anthropic-beta: ce-project-tags-2026-10-09`. The same `404` also appears for an organization without access to project tags, a beta for eligible Claude Enterprise organizations.